**bedrock-runtime has everything plain Amazon Bedrock has for fallback credit, plus the newer models. Correct?**

Not correct: the two lists share no model. For the fallback credit beta on the Messages API, which cuts the cost of retrying a refused request on another model, they divide like this:

| Offering | Models |
| --- | --- |
| Amazon Bedrock (bedrock-runtime) | Claude Opus 5.6, Claude Sonnet 5.6, Claude Fable 5.2 |
| Amazon Bedrock | Claude Opus 5.5, Claude Opus 5, Claude Sonnet 5.5, Claude Fable 5.1, Claude Fable 5, Claude Mythos 5.1 |

So bedrock-runtime lists three models and isn't a superset of the six on Amazon Bedrock. Check the row for the offering that you actually call. On both, the token is bound to your caller identity because there are no workspaces.